An administrator who wants to compare a skill's Office Agent use in Excel, Outlook, PowerPoint and Word can get that split from the Claude API. Organizations on a Claude Enterprise plan call `GET /v1/organizations/analytics/skills` (Get Skill Usage) with a `read:analytics` key, and each skill's row holds a separate entry for the four products. Those entries are named `excel`, `outlook`, `powerpoint` and `word`, they describe a single skill on a given day, and they sit inside the row's `office_metrics` object.